`HttpResponse` is the type that binary-response methods return in the Anthropic C# SDK. These methods serve Claude API responses that shouldn't necessarily be parsed, such as non-JSON data. `client.Files.Download` is one of them. It takes a `FileDownloadParams` from the `Anthropic.Models.Files` namespace, whose `FileID` property identifies the file.

```csharp
using System;
using Anthropic;
using Anthropic.Models.Files;

AnthropicClient client = new();

FileDownloadParams parameters = new() { FileID = "file_id" };

var response = await client.Files.Download(parameters);

Console.WriteLine(response);
```